**Pre-launch checklist: a Managed Agents agent with limited web access**

Run through these five checks before releasing a Claude agent on Managed Agents whose `web_search` and `web_fetch` tools are limited by domain lists. `allowed_domains` names the only hosts a tool can reach, and `blocked_domains` names hosts it can never reach.

1. **Platform.** Confirm that the agent runs on the Claude API, Claude Platform on AWS, or Claude Models on Google Cloud (Anthropic managed). Those three carry web domain restrictions for Managed Agents, in Beta, for all models.

2. **Header.** Confirm that requests include the beta header `managed-agents-2026-04-01`. Using the restrictions through Managed Agents requires it. No other required beta header is listed for the feature, and the Messages API has none listed for it.

3. **Placement.** Open the agent toolset and find the `web_search` and `web_fetch` entries. The `allowed_domains` or `blocked_domains` field belongs on those entries, and each tool carries its own list.

4. **Size and characters.** Count the domains in each list and stop at 64. Check that each one uses ASCII characters only.

5. **Paths.** Read every `web_fetch` domain and look for anything after the host name. This fragment passes:

```json
"allowed_domains": ["docs.example.com"]
```

This one does not, because `/guides` is a path:

```json
"allowed_domains": ["docs.example.com/guides"]
```

The fifth check matters most when a teammate who knows the Messages API wrote the list. The ban on paths in `web_fetch` domains is one of the points where Managed Agents departs from the Messages API, so habits from one may not hold in the other.